**When a turn stalls waiting for approval**

A turn that sits idle on a self-hosted runner may be waiting for a person. Claude Code sessions in self-hosted environments (a public beta for Team and Enterprise plans) run without an attached terminal, so the session UI is where approval requests appear. Any tool call not covered by a pre-approval raises one there, and the turn can't move on until the user replies. The cause of such a stall is an unanswered permission prompt.